A finance analyst is asked to review a proposal for a website that rearranges itself for every visitor. Her two questions are whether the pages would lag and whether the model bill would be unmanageable. Anthropic's customer story on Netomi, the company behind the Claude-powered Cortex interface and the ADX Studio (Agentic Digital Experience) product, reports a figure for each question. On speed, it reports sub-second adaptation of the digital experience to each customer's activity as they browse. On spending, it reports less than 10% of the cost to adapt a full website in real time. The baseline for that percentage matters: the comparison is with running every interaction through a frontier model live. Both numbers describe Netomi's own system.